Parallelizing complex work is the purpose of letting one agent start other agents and direct what they do. When Anthropic announced this capability on April 8, 2026, it was in research preview, and developers had to request access to use it. The capability is named multi-agent coordination, and it is one of the features of Claude Managed Agents on the Claude Platform.